**Subtitles in bursts, then hours of silence**

A subtitling pipeline polishes one episode through rapid back-to-back Claude calls, then sits idle for several hours until the studio uploads the next. The developer picked the longest storage option for the show's style guide "to be safe".

That option is the 1-hour prompt cache duration on the Claude API, and it helps in neither phase. During a burst nothing pauses, so the 5-minute default already covers every turn. In Anthropic's no-pause measurements the default cost about 19% less than the 1-hour setting on Claude Sonnet 5.5, and about 15% to 18% less on Claude Opus 5.5.

The idle stretch is no better. On any model, a gap over an hour expires both durations, and the 1-hour setting then re-writes the cached prefix at 2x the input price rather than 1.25x. This pipeline should return to the 5-minute default.